**Q: My guess is that the SuperMe plugin for Claude just boils a pile of expert opinions down to one tidy answer. Is that how it works?**

No, its listing in the Claude marketplace describes something different. When you ask SuperMe for advice, ideas or feedback, the listing says you see three things: constructive pushback, key context and relevant trade-offs. It says these are "debated in real time by the actual people who've done the work—not just a single, summarized chat response." So the format the listing promises is a debate among several voices, drawn from what it calls top operator profiles across product, growth and marketing. This is SuperMe's own account of the experience, as presented on its marketplace page.